The organization is the unit at which Anthropic enforces HIPAA readiness, its arrangement for processing protected health information (PHI) on the Claude API under a Business Associate Agreement (BAA). A company that needs HIPAA-ready access and also needs general-purpose API access should therefore use separate organizations, one for each. This matters for features as well: when a workload that doesn't require HIPAA readiness needs a feature that isn't eligible, such as code execution, it goes in a separate organization.